**Q: Our CI has Workload Identity Federation configured and an old `ANTHROPIC_API_KEY` still in the environment. I figure the Claude SDK prefers the short-lived token. Does it?**

It's the reverse. Whenever `ANTHROPIC_API_KEY` is set, both the Claude SDK and the `ant` CLI use that key and don't go looking for Workload Identity Federation (the method that gives workloads short-lived tokens through an identity provider) or for a CLI sign-in. Your jobs are therefore running on the old key.

One exception matters here: a credential that your code passes directly to the SDK comes ahead of the variable. If your code passes none, unset `ANTHROPIC_API_KEY` everywhere it runs so that the key stops taking priority.